# Decision guide: choosing the model credential for Claude Code self-hosted sessions

Sessions in a Claude Code self-hosted environment (public beta on Team and Enterprise plans) can call the model through Amazon Bedrock or Google Cloud's Agent Platform, formerly Vertex AI. They need a cloud credential to do so. Four questions settle which one.

**What may the identity do?** Assume that code in the session can use it. The credential has to be readable where Claude Code runs, and Claude's shell commands, your Claude Code hooks and stdio MCP servers share Claude Code's user and environment. Anyone who achieves code execution, including by prompt injection, can use the credential at your cost until it stops being valid, and hardening cannot remove it. Grant only this:

| Provider | Preparation | Permissions |
| :- | :- | :- |
| Amazon Bedrock | Submit use case details | `bedrock:InvokeModel` and `bedrock:InvokeModelWithResponseStream`, limited to the sessions' inference profiles and the foundation models behind them |
| Agent Platform | Enable the API, request model access | A custom role with only `aiplatform.endpoints.predict` |

**Do you block the cloud metadata endpoint outright?** If so, credentials delivered through it, an instance profile for example, are unavailable to Claude Code as well. Choose a file-based web identity, which has no dependency on that endpoint. IAM Roles for Service Accounts (IRSA) on Amazon EKS and a Workload Identity Federation credential file are both of this kind.

**Can sessions run long?** A session can last longer than its credential, so prefer a method that renews itself, such as a file-based web identity.

**Does a wrapper script export credentials?** A wrapper is the executable the runner starts in place of the Claude Code binary. Values it exports are not renewed while Claude Code runs. Claude Code also takes AWS credentials from its environment, so AWS credentials exported for unrelated work can end up signing model requests.